**I'm building a dashboard of our plugin quota. Is there anything in the responses that tells me which limit I'm up against?**

Yes. Responses from the Claude Enterprise Plugins API include `anthropic-ratelimit-requests-*` headers for the limit that applies to that request. Two cases deserve care when you chart them.

On marketplace validation, the headers describe the 10-requests-per-minute validation limit, even though validation also counts toward the 300-per-minute read limit. On a `429`, they describe whichever limit refused the request. A throttled validation call can therefore show the read limit if that was the one exceeded. Keep a separate series for each limit so that the numbers aren't mixed.